Before a partners' meeting, a portfolio manager wants to see which positions moved the realized result the most, whether up or down. If she asks Claude for cost basis results through the tres-cost-basis skill of the TRES Finance plugin for Claude Code, the skill specifies a layout that fits the question.

Assets that have cost basis data (their `costBasis` field is not null) go into a table sorted by absolute realized P&L, descending. Because the sort uses the absolute value, a large loss ranks as high as a gain of the same size. The table has five columns: Asset, Wallet, Holdings, Cost Basis ($) and Realized P&L ($). Gains are marked green with a +, and losses are marked red with a -, so she can tell the direction of each row at a glance.